A procurement analyst wants to know what technical leaders and working engineers pick when several AI models are on offer side by side. Delivery Hero supplies two measures, both reported in a Claude customer case study. The first is opinion: a survey of Delivery Hero's CTO group gave nine votes to the Claude setup and two to the next closest alternative. The second is usage. Delivery Hero routes engineers to the models on Google Cloud through LiteLLM, a proxy placed in front of the platform, and Claude models accounted for roughly 95% of all LiteLLM requests across the company's central engineering teams. The analyst should keep the scopes distinct in his notes: the 9-to-2 result comes from the CTO group, while the 95% share describes requests from central engineering teams, who had other Google Cloud models available.